A robotics team keeps its Claude Enterprise plugins on a self-hosted Git server and wants to check a downloaded copy before import. The developer wonders whether to repack it, since everything sits inside one top folder.

No repacking is needed for that. The Plugins API's `validate_archive` endpoint (Claude Enterprise only) accepts contents at the root or wrapped in one folder. The request is `multipart/form-data` with exactly one part, `archive`, sent as a file part with a file name; no other form field is accepted. The file is a `.zip` of the marketplace directory, 32 MB at most, using only DEFLATE or STORE compression. In the Python SDK, with an Enterprise Admin API key holding `read:plugins` or `write:plugins`:

```python
client = anthropic.Anthropic()

with open("marketplace.zip", "rb") as archive:
    report = client.organization.plugin_marketplaces.validate_archive(archive=archive)

print(f"total_plugin_count: {report.total_plugin_count}")
```